**Q: With Claude Managed Agents, must I redefine my system prompt and tools for every new task?**

You define them once. In Claude Managed Agents (beta), that definition is called an agent, and it bundles five things: the model, the system prompt, the tools, the MCP servers (connections to external tool providers) and the skills. After creating the agent, you refer to it by its ID across sessions, where a session is one running instance performing a specific task.

Suppose you build a code-review agent. You would create it a single time, then launch a session for each review by pointing at the same agent ID together with an environment configuration.